Effectively infinite conversations became possible with Claude Opus 4.6 on February 5, 2026, through summarization of the conversation context that happens on the server side rather than in the developer's client. The feature was released in beta, and Claude Opus 4.6 was the model that it was available on at launch. Anthropic calls it the compaction API.